**The only special key name in `shared`**

Content reused across a lesson's documents varies in form, so Anthropic's k12-lesson-differentiation skill accepts several value types in the `shared` block of `differentiation.json`. Plain text is a string, composed content is one block or an array of blocks, and content that differs by audience is a faceted object, `{teacher: …, student: … or null, stimulus?: block[]}`. The name chosen for a key triggers no particular rendering, with a single exception. The key that joins `standard_code` and `standard_text` together is `standard`.